The in-chat preview that Claude shows for a generated document, such as a Word investment memo, may not display the final typography, spacing hierarchy and formatted tables that the document actually has. To see the complete output and continue editing it, the user should download the file and open it. Drafting such a memo from connected financial data platforms uses capabilities available to Claude Enterprise customers.